A `setPublisherModelConfig` request for `claude-opus-5-6` switches on data sharing for one location on Claude Models on Google Cloud (Google managed), which gives Anthropic access to your prompts to Claude Opus 5.6 and its responses. Repeat it for each location in use, such as `global` or `us`, with these values:

* `publisherModelConfig.dataSharingEnabledProvider`: `ANTHROPIC`
* `updateMask`: `dataSharingEnabledProvider`

By default, VPC Service Controls blocks data sharing. A project under its protection has to file a support case with Google Cloud to have sharing allowed.